Elena maintains a shared configuration layer through which several teams define tools for their Claude API agents. She keeps finding mistyped values in the field that lists permitted callers, so she wants a fixed set of choices to validate against.

The field is `allowed_callers`. In the beta Messages endpoint (`POST /v1/messages`), it is an optional array on each of these tools: the text editor `text_editor_20250728`, web search `web_search_20250305`, web fetch `web_fetch_20250910` and web search `web_search_20260209`. All four accept the same values:

- `"direct"`
- `"code_execution_20250825"`
- `"code_execution_20260120"`
- `"code_execution_20260521"`

```json
{
  "type": "web_search_20260209",
  "name": "web_search",
  "allowed_callers": ["direct", "code_execution_20260120"]
}
```

Elena can use one four-value list to check all four tools. Her validator should expect an array rather than a single string, and it should let definitions omit the field.